**Row present, OEE missing**

Availability remains visible on the floor view for a machine that has a figures-block row but no value for OEE, overall equipment effectiveness. In that case `daily-production-report` greys the machine, lists the reason that OEE is absent and labels it "OEE N/A". The condition is specifically that the row exists while its OEE does not, as set out in the claude-for-manufacturing plugin's floor layout contract.